**A backslash path to a file called `doc2.md`**

Two separate faults can meet in a single reference inside an Agent Skill. A backslash separator is a Windows-style path, which causes errors on Unix systems, and a name like `doc2.md` reveals nothing about content. Both matter since Claude moves through a Skill's directory the way it would a filesystem. The corrections are forward slashes, as in `reference/guide.md`, and descriptive file names such as `form_validation_rules.md`.